The dsar-response skill in Anthropic's claude-for-legal privacy-legal plugin, which drafts replies to Data Subject Access Requests (DSARs), states three things it does not do. It does not query systems directly; it walks through the checklist while a human or a connected tool runs the actual queries. It does not make exemption calls on close cases and instead flags them for a lawyer. It does not send the response: it drafts, and a human reviews and sends.